A prefill, where the request supplies the start of Claude's reply, conflicts with thinking in the Claude Messages API. So does a forced tool call, where the request requires Claude to call a tool. With either one, the request skips thinking or returns an error. Thinking is the step in which Claude works through a problem before answering, so a task that depends on it should avoid both.